# How to Receive Audio in a Linux Zoom Video SDK Bot

These steps follow the session-join example in the Zoom plugin (anthropics/knowledge-work-plugins on GitHub), where a C++ class named `BotDelegate` handles Zoom Video SDK events on Linux and `video_sdk_obj` is the SDK object.

**1. Start audio once the session is joined.** Inside `onSessionJoin()`, fetch the audio helper and call `startAudio()`. Subscribing to raw audio is optional and happens only after a successful start; a failed start prints its error code instead.

```cpp
IZoomVideoSDKAudioHelper* audio = video_sdk_obj->getAudioHelper();
if (audio) {
    ZoomVideoSDKErrors err = audio->startAudio();
    if (err == ZoomVideoSDKErrors_Success) {
        printf("  Audio started\n");
        audio->subscribe();
    } else {
        printf("  Failed to start audio: %d\n", err);
    }
}
```

**2. Pick a raw audio callback.** Use `onMixedAudioRawDataReceived(AudioRawData*)` for a mix of all participants. Use `onOneWayAudioRawDataReceived(AudioRawData*, IZoomVideoSDKUser*)` for per-user audio, which arrives with the user it came from.

**3. Read the data.** An `AudioRawData` object exposes a buffer, its length and its sample rate. The example shows these three lines commented out in the mixed-audio callback, so they need uncommenting before they run:

```cpp
char* buffer = data_->GetBuffer();
unsigned int len = data_->GetBufferLen();
unsigned int sampleRate = data_->GetSampleRate();
```

**4. Watch who is muted.** `onUserAudioStatusChanged` receives a list of users. For each one, call `getAudioStatus()`, confirm that the returned `IZoomVideoSDKAudioStatus*` is not null, and then ask `isMuted()`:

```cpp
IZoomVideoSDKAudioStatus* audioStatus = user->getAudioStatus();
if (audioStatus) {
    printf("[EVENT] Audio status for %s: Muted=%s\n",
          user->getUserName(),
          audioStatus->isMuted() ? "Yes" : "No");
}
```